**`defer_loading` inside a `definition`**

`defer_loading` is accepted in the `definition` of a `tool_definition`, which takes a tool's usual configuration on the Claude Messages API (beta header `inline-tools-2026-09-15`). So is `cache_control`, the field that sets a prompt cache breakpoint. The two don't combine, because a deferred definition can't carry `cache_control`. Where `cache_control` is used, it goes in a single place, either on the `tool_addition` block or within the definition, and it uses up part of the request's breakpoint limit.